Understanding how content flows and cutting compelling clips out of longer videos were the strengths that the claude.com case study on Descript credits to Claude in its first role at the company. That role began in mid-2024 and predated Descript's agent. The language model was then one API call within a fixed pipeline, powering structured workflow features of the video editor that included "Create clips" and "Edit for clarity".